**Which callback URL do I register in Entra so Claude Code can sign in with a browser rather than the broker?**

Open the Entra app registration whose client ID appears on your **Connection** page, and under **Mobile and desktop applications** add this redirect URI:

```
http://127.0.0.1/gateway-sign-in/callback
```

If **Redirect host** is set to `localhost`, add the `localhost` form of the address. Should the portal refuse the address, add it in the app manifest as a redirect URI for a public client (mobile and desktop). This step applies when your connection's sign-in flow is `broker`, meaning the operating system's identity broker, which Claude Code in the terminal can't use.